A host already visible in the form while connecting Salesforce to Claude Tag should not be mistaken for a working value. It is only an example, and it does not resolve to anything. Before pressing **Connect**, the admin enters the Salesforce org's own host, in the style of `yourcompany.my.salesforce.com`. The field where this example appears, and where the real host goes, is **Allowed websites**.